**Getting Terraform support for the Claude Platform**

To manage Claude Platform resources with Terraform, a user installs a provider from the Terraform Registry by giving the value `anthropics/anthropic`:

```
source = "anthropics/anthropic"
```

Anyone who wants to read the implementation can find it in a GitHub repository. Configurations written during the beta may need updates, since Anthropic says that resource types and arguments can change in that period. The package identified by this value is the official Anthropic Terraform provider, announced on Dec 3, 2026.